**I'm on Max and Claude keeps ignoring the Claude Science plugins. Is there a setting I should look at?**

Yes. Open **Settings > Capabilities** and make sure **Create and edit files** is turned on. If you don't see that label, look for **Code execution and file creation**, which is the name some accounts show for the same setting.

This check applies to Pro, Max, and Ultra plans whenever Claude answers without using the Claude Science (beta) plugins. It works differently on Team and Enterprise plans, where an Owner of the organization controls the setting, so members on those plans need to ask an Owner about it.